Every placeholder left in a finished configuration should be a deliberate choice by the user, not a question that scrolled past. To ensure this, Claude is told to say, "Before I write your configuration, here's what's still open: [list]. Want to fill any of these now, or leave them as placeholders?" and then wait. A related boundary covers the LIMITED DATA flag, which is for documents a user decided to skip and not for questions the interview itself passed over. This ban on silent gaps is part of the employment-legal plugin's cold-start-interview skill in anthropics/claude-for-legal.